IG Group is a global online trading and financial services firm. Anthropic's guide "Claude for the financial industry" says IG Group has streamlined internal processes across its teams. The guide singles out one team for a number: the analytics function alone was saving 70 hours a week on AI-assisted analytics and query handling.